A warehouse-automation developer has a dispatcher that executes any tool call it finds in a Claude reply, such as moving stock or printing labels. He wants to know when a reply's calls should be left alone.

His requests enable Resumable Messages, the Claude API beta (header `resumption-2026-10-08`) for pausing and resuming turns. When a response has no `available` token in `stop_details.resumption`, two values of `stop_reason` rule out execution. With `refusal`, the response's tool calls must not be run; at a refusal, the resumption type can be `available_on_other_model`. With `schema_enforcement_failed`, which is rare, he discards the whole response and runs none of its tool calls.

The dispatcher therefore checks `stop_reason` for both values before it looks for calls to execute.